**Isn't `response.content` just the string Claude wrote about my image? How do I print the answer?**

It isn't a plain string. In the Anthropic Python SDK, `response.content` holds content blocks, each with a `type`, so you pull the text out of them. The Claude Cookbook tutorial on passing images to the Claude API (published March 3, 2024) keeps only the blocks whose `type` is `"text"` and joins their `text` values:

```python
response = client.messages.create(model="claude-opus-5-5", max_tokens=2048, messages=message_list)
print("".join(block.text for block in response.content if block.type == "text"))
```

In this code `client` is an `Anthropic()` instance and `message_list` contains your image and prompt. The condition `block.type == "text"` skips any block that is not text, and `"".join(...)` merges what remains into one string.